**Q: Someone opted one of our workspaces into a clearance grant. Will that show up in the compliance activity feed, and what do I look for?**

Look for the activity type `platform_clearance_workspace_grant_request_set` in the Claude Compliance API feed at `GET /v1/compliance/activities`. It is recorded when a workspace's clearance grant request is created or updated. Three fields describe the change:

- `grant_type`: the clearance grant type.
- `workspace_id`: the workspace the request concerns.
- `opt_decision`: whether the workspace is opted in or out of the grant.

The `actor` field identifies who performed the action. To list only these activities, filter by type:

```
GET /v1/compliance/activities?activity_types[]=platform_clearance_workspace_grant_request_set
```

A new request and a later change share this one type, so the type name alone does not distinguish them.